**Q: Can I script rotation of my Claude Code routine token? I'd like old and new to overlap during deploys.**

Neither is possible. There is no public API for managing the bearer tokens used by the experimental routine fire endpoint, `POST /v1/claude_code/routines/{routine_id}/fire`, which starts a run of a routine saved in Claude Code on the web. You generate and revoke tokens in the routine's API trigger settings at claude.ai/code/routines.

Overlap is ruled out because generating a new token revokes the previous one. Callers still sending the old value need the new token before they can fire the routine again, so plan to update your stored secret right after generating. Copy the `sk-ant-oat01-` token when it appears, since it is shown once and cannot be retrieved later.